**Keeping working notes out of the main conversation**

An engineer at a game studio, Oksana, watches her Claude Agent SDK agent investigate a crash. Every search and every file read lands in the main conversation. Her workaround is to start a second session by hand and paste its conclusion back.

Subagents do this for her. A subagent is a separate agent instance spawned by the main agent, and it provides context isolation: each one runs in its own conversation. That conversation starts fresh, with one exception, which is when the subagent is a fork. Forked or not, the intermediate tool calls and their results stay inside the subagent, and only its final message returns to the parent.

Oksana defines a crash-investigation subagent with the `agents` parameter in her `query()` options. The searching happens in the subagent's conversation, and the main agent receives the final message alone.